Before installing anything, a training coordinator wants to know whether one tool can help across the whole life of a slide deck. His needs run from ordering the story to fixing fonts, writing what the speaker says and checking the exported file. He looks at Presentations & Slides Design - Automations.app, a plugin in the Claude marketplace. Its listing says that the 23 skills cover story structure, slide layouts, typography, visual systems, charts, accessible design, investor and sales decks, marketing strategy, research, speaking notes, redesign and export QA. His list maps onto those areas: story structure for the order, typography for the fonts, speaking notes for the talk and export QA for the final check. The listing names PowerPoint, Google Slides and other decks as the formats, and it has an "Add to Claude" button.